Argo CD before 3.1 deploys the Claude Enterprise MCP tunnel chart from a source that has a `chart` field, and such a source accepts only a version. Pinning the chart you verified therefore takes two moves. First, copy it to a registry that you control and that has immutable tags. Second, set the exact version in the source.